**Category placeholders in the Enterprise Search plugin**

Enterprise Search is a plugin in Anthropic's knowledge-work-plugins GitHub repository. It is designed primarily for Cowork, Anthropic's agentic desktop application, and it also works in Claude Code. One query searches all of a user's connected tools at the same time, so the plugin needs a way to refer to those tools without fixing which products they are.

It does this with placeholders of the form `~~category`. Wherever a plugin file needs to mention a tool, it writes the category with two leading tildes, as in `~~chat` or `~~email`. The placeholder stands for whatever tool the user connects in that category. For one user `~~chat` might mean Slack. For another it might mean Microsoft Teams, or any other chat tool that has an MCP server.

The plugin's CONNECTORS.md file gives the reasoning behind this convention. It calls plugins "tool-agnostic," meaning that they describe workflows in terms of categories such as chat, email and cloud storage rather than specific products. A file named `.mcp.json` pre-configures specific MCP servers, but the plugin is not limited to those: any MCP server in a given category works.

Seven connector categories are defined for Enterprise Search, each with its own placeholder:

1. Chat: `~~chat`
2. Email: `~~email`
3. Cloud storage: `~~cloud storage`
4. Knowledge base: `~~knowledge base`
5. Project tracker: `~~project tracker`
6. CRM: `~~CRM`
7. Office suite: `~~office suite`

Some placeholders contain a space, such as `~~cloud storage`, and `~~CRM` is written in capitals.